**Does valid JSON still count if a Claude Code hook exits with 1?**

*My `PreToolUse` hook prints its decision as JSON, then a cleanup line fails and the script exits 1. Is the decision thrown away?*

Usually not. On an event such as `PreToolUse`, when the hook exits with a code other than 0 or 2 and stdout holds a JSON object that passes schema validation, Claude Code disregards the exit code. The run is treated as a success, and the JSON fields alone determine the outcome. The exception is a hook whose failure blocks the action, such as one with its `onFailure` field set to `"block"`: there the same run counts as a failure. Exit 0 remains the intended code for JSON output.